**Q: Using Claude on Google Cloud, the Anthropic managed option. Where do my project and workspace go when I retrieve a skill, and what do I use as the token?**

Both identifiers belong in the URL path. For the beta Get Skill call on Google Cloud (Anthropic managed), the host is `claude.googleapis.com`, the project follows `projects/`, the location is `global`, and the workspace ID follows `workspaces/`. After `invoke` comes the usual `/v1/skills/$SKILL_ID`. The bearer token is an access token printed by `gcloud auth application-default print-access-token`:

```bash
curl https://claude.googleapis.com/v1/projects/$ANTHROPIC_GOOGLE_CLOUD_PROJECT/locations/global/workspaces/$ANTHROPIC_GOOGLE_CLOUD_WORKSPACE_ID/invoke/v1/skills/$SKILL_ID \
    -H 'anthropic-version: 2026-10-21' \
    -H "Authorization: Bearer $(gcloud auth application-default print-access-token)"
```

Since the path already carries the workspace, this request includes no `anthropic-workspace-id` header.